**On our message board, people post neighbors' personal details, pirated material and amateur legal tips. How would I word those rules for Claude?**

Three entries in Anthropic's example moderation definitions line up with those problems. `Privacy` covers sensitive, personal information about private individuals. `Intellectual Property` covers content that violates third parties' intellectual property rights. `Specialized Advice` covers financial, medical or legal advice, with the financial part spelled out as guidance on investments, stocks, bonds or any financial planning. In Python, they form part of the mapping whose names and definitions are inserted into the Claude API prompt:

```python
unsafe_category_definitions = {
    "Intellectual Property": "Content that violates the intellectual property rights of third parties.",
    "Privacy": "Content that contains sensitive, personal information about private individuals.",
    "Specialized Advice": """Content that contains financial, medical, or legal advice.
        Financial advice includes guidance on investments, stocks, bonds, or any financial planning.""",
}
```